**819 or 840: the height to use when converting Claude's screenshot coordinates**

After a standard-resolution-tier Claude model shrinks a 1920×1080 screenshot to 1456×819, two heights are in play. The screenshot's content spans 819 rows, while the image Claude perceives has 840, the next multiple of 28. Normalizing or rescaling should divide by 819, because dividing by 840 would distort each y value by a small factor. The extra 21 rows are blank and sit at the bottom. They come from padding, which Claude adds to the bottom and right edges of all images, resized or not, just as it turns 924×1307 into 924×1316.